**I changed the proxy config for our Claude Enterprise MCP tunnel on Docker Compose. Surely restarting just the `mcp-proxy` container is enough?**

Avoid that, because a restart of the proxy alone can cut open calls. Make your edits in `config/`, then recreate the proxy (`mcp-proxy`) and the tunnel client (`tunnel-client`) together. Run this in the install's deployment directory:

```bash
docker compose stop tunnel-client &&
  docker compose up -d --force-recreate mcp-proxy tunnel-client &&
  sleep 5 && docker compose logs mcp-proxy
```

The command stops the tunnel client first. A stopping tunnel client takes no new requests and gives open calls up to 60 seconds to end. Both containers are then created again, and the proxy's log is printed so you can check for `mcp-proxy listening`.